# Worked example: Claude Code exits at startup on a managed laptop

Priya has `ANTHROPIC_API_KEY` set in her shell. Her administrator then sets `forceLoginMethod` to `"gateway"` in the laptop's managed settings, the Claude Code settings that an administrator controls. She has not selected a cloud provider with a variable like `CLAUDE_CODE_USE_BEDROCK`, so her sessions now need the Claude apps gateway (Cloud gateway) sign-in.

She runs `claude`, and it exits with:

```text
Administrator policy requires a Cloud gateway sign-in on this machine, but this session is configured with an API key from ANTHROPIC_API_KEY, which a gateway machine does not accept.

To continue: unset ANTHROPIC_API_KEY (or run in a shell without it), then run claude and sign in with /login.
```

**Why it exited.** A startup exit can occur when managed settings set `forceLoginMethod` or `forceLoginOrgUUID` and an API credential is present. Priya's shell variable qualifies. So would `ANTHROPIC_AUTH_TOKEN`, an `apiKeyHelper` setting, or a key saved by a previous Claude Console login.

**Reading the message.** It states which credential the session is configured with, where that credential is set, and the step that removes it. Priya follows the closing instructions:

```bash
unset ANTHROPIC_API_KEY
claude
```

Inside Claude Code she runs `/login` and signs in on the **Cloud gateway** screen.

**A colleague's variation.** Tomás, on v2.1.270, gets a message that lists `ANTHROPIC_API_KEY, ANTHROPIC_AUTH_TOKEN, or apiKeyHelper` without identifying one. Versions v2.1.261 through v2.1.283 worded it that way. Since he cannot tell which credential applies to him, he updates to v2.1.284 or later and starts `claude` again to get the message that names it.